Two payroll providers have made the shortlist at a landscaping company, and each sales deck emphasizes different things. The office manager wants both laid out against the same criteria.

The `/vendor-review` skill in the Operations plugin of Anthropic's anthropics/knowledge-work-plugins repository handles this with a comparison matrix. When vendors are being compared, the skill tells Claude to produce a side-by-side matrix covering seven dimensions: pricing, features, integrations, security, support, contract terms and references. Both providers are set against the same seven headings, whichever ones their sales material favors.

The skill's tips give the wording that gets this analysis: "Compare Vendor A vs Vendor B". The office manager substitutes the two providers' names in that request and supplies details such as each one's pricing, contract terms or proposal document.